**Q: Newbie here. "Marketplace" sounds like a store. What is it in Claude Enterprise plugins, and what does `manual` mean on one?**

Think of it as a container that holds plugins. Two properties describe every marketplace: an owner and a source.

The owner is either the organization or, for a personal marketplace, a single member. The source says how plugins arrive. A value of `manual` means they are uploaded, as opposed to synchronized from a Git repository. Uploads can happen in claude.ai, and for an organization marketplace they can also come through the Plugins API.

Plugin names are scoped to this container. A name such as `sales-toolkit` is unique within its marketplace, so one marketplace can't hold two plugins with that name.